A network engineer named Tobias is drawing a diagram of a meeting-notes service for a design review, and he asks the developer how many live connections each Zoom stream holds open and what travels on each.

The answer for Zoom RTMS is two WebSocket connections, according to the manual WebSocket example in the RTMS skill of the Zoom plugin for Claude (`anthropics/knowledge-work-plugins`). The signaling WebSocket is the control plane: it handles the handshake, the heartbeat and start/stop. The media WebSocket is the data plane: audio, video, transcript, chat and share content arrive there. Both are required. The example tracks them in separate maps, keyed by stream ID:

```javascript
const signalingConnections = new Map();
const mediaConnections = new Map();
```

Tobias draws two lines per stream, one labelled control and one labelled data.